If the SDK or the `ant` CLI authenticates with an API key when an access token was intended for the beta Usage and Cost Analytics API on Claude Platform, check the environment. The key wins whenever both credentials are present, so `ANTHROPIC_API_KEY` has to be unset. Direct HTTP callers handle this in headers, dropping `x-api-key` and sending `authorization: Bearer` with the token. SDK and CLI callers put the token in `ANTHROPIC_AUTH_TOKEN`.